**Q: Our plant calls things by different names than the Claude for Manufacturing plugin does. Can I rename the headings in the config profile to match our vocabulary?**

No. In the Claude for Manufacturing plugin, which lives in the anthropics/claude-plugins-official repository, the onboarding skill's reference file `config-profile.md` is the contract for the plant config profile. Every other skill finds what it needs in the profile by matching headings, so the headings and field names are not editable per plant. A heading such as `## Plant context` or `### Systems` has to read the same at every plant. The values under those headings are the part that is yours: company name, sites, the systems you run and so on.